**Sparing the MCP server a second tool-list request**

The Claude Messages API can skip asking an MCP connector server for its tools again on the turn after that server was added mid-conversation (beta). To get this, leave the previous assistant message unedited when sending it back, and continue to send `inline-tools-2026-09-15` together with `mcp-client-2026-09-15` or `mcp-client-2026-11-21`. Pinning the server's tool list is the alternative for anyone who wants to define the list themselves. In the unpinned case, the list that the API reuses is the one stored in the assistant message's `mcp_tool_listing` block.